Linking is the setup step that comes before sending a user profile ID from Amazon Bedrock, Vertex AI or Microsoft Foundry. A user profile ID (prefix `uprof_`) attributes a Claude request to an end customer. The link connects your cloud side to the organization where the profiles were created. On Bedrock you link your AWS account, on Vertex AI your Google Cloud project, and on Foundry the organization that holds your Foundry resource. For Foundry this applies only to deployments hosted on Anthropic.